**Worked example: one call to the assertion callback**

A team runs a self-hosted Claude Managed Agents server whose model gateway takes short-lived tokens, so it uses the `oauth_exchange` credential supplier. That supplier relies on an HTTP callback that the team builds, which returns an assertion (a signed statement, usually a JWT) for the server to exchange for an access token. When a token is needed for a session that a single sign-on user created, the callback receives a `POST` with this JSON:

```json
{
  "version": 1,
  "purpose": "inference",
  "session": {
    "id": "sesn_011CZkZAtmR3yMPDzynEDxu7",
    "agent_id": "agent_011CYm1BLqPXpQRk5khsSXrs",
    "environment_id": "env_01595EKxaaTTGwwY3kyXdtbs"
  },
  "principal": {
    "issuer": "https://login.example.com/oauth2/default",
    "subject": "00u1a2b3c4d5e6f7g8h9"
  },
  "request_id": "req_011CSHoEeqs5C35K2UUqR7Fy"
}
```

The team's parser is written to skip any field that it doesn't recognize, which is how the callback should behave.

`principal` identifies whoever created the session. Because this caller signed in through single sign-on, `issuer` holds the caller's `issuer_url` and `subject` holds the caller's subject. Had the session been created with the server API key, the value would have been `{"issuer": "cma", "subject": "server"}`.

The callback signs a JWT for this user and replies with status `200`:

```json
{ "assertion": "<signed JWT>", "reuse": "session" }
```

It picks `session` because the resulting token names one user, and that value confines the token to the session in the request. `session` is also the default. The other value, `deployment`, lets sessions share a token and belongs only on a token that names the organization and no person.

Suppose the callback had failed instead. The turn would end with a `session.error` event of type `model_request_failed_error`, the session would remain usable, and the team would find the cause in the server log by searching for `credential supplier failed`. A failure at the token endpoint shows up the same way.